The Claude in Chrome pilot, which Anthropic announced in August 2025 to test a browser extension that acts for the user, called for a particular kind of participant. Anthropic said it was looking for trusted testers who met two conditions. They had to be comfortable with Claude taking actions in Chrome on their behalf, and their setups could not be safety-critical or otherwise sensitive.